`/btw` and `/ultrareview`, two Claude Code slash commands, had their error behavior changed in version 2.1.299. A `/btw` side question in a non-interactive session now returns a timeout error if it is still unanswered after 11 minutes. The errors shown when `/ultrareview` can't upload a repository no longer suggest `git add .`, because that command could stage or commit untracked files such as `.env`.